A help desk technician at a water utility gets a ticket: an engineer installed the agency's add-on in Claude Desktop, but the server bundled with it never comes up.

The add-on is a plugin delivered through Claude for Government, a package that changes how Claude works. A plugin can declare MCP servers of its own. Claude Desktop handles these in two ways: it can run a local MCP server that the plugin declares on the member's machine, or it can connect to a remote one.

When such a server does not start or does not connect, three settings are the ones to check:

- **Let members add their own connectors**
- **Member-added connectors**
- **Blocked connectors**

A connector is what gives Claude access to another service. The technician passes these three setting names to the tenant administrator or organization owner, who can check them.